**Catching mistakes in converted instrument data**

An Allotrope Simple Model (ASM) file can go wrong in several ways. The technique may be misassigned, for instance plate reader in place of multi-analyte profiling. Field names may be hyphenated where the convention is space-separated. Calculated data may lack traceability via `data-source-aggregate-document`, measurements or calculated values may have no unique identifiers, required metadata may be absent, and units or sample roles may be invalid. Each of these is covered by `validate_asm.py`, the validation script in Anthropic's `instrument-data-to-allotrope` skill.